**`SESSION_STORE_POSTGRES_URL` and the Postgres conformance tests**

`SESSION_STORE_POSTGRES_URL` enables the conformance tests of the reference Postgres session-store adapter in the Claude Agent SDK for TypeScript. Without it they skip automatically. They are live-only because Postgres has no in-process mock comparable to `ioredis-mock`. Every run creates a table with a random suffix and `DROP`s it on teardown.

```bash
docker run -d -p 5432:5432 -e POSTGRES_PASSWORD=postgres postgres:16-alpine
cd examples/session-stores/postgres
npm install
SESSION_STORE_POSTGRES_URL=postgresql://postgres:postgres@localhost:5432/postgres \
  npm run test:live
```